**What do I need to set up on the Snowflake side before connecting it to Claude Tag?**

Create a Snowflake user that exists only for the agent, and give it a read-only role. Scope that role to the databases and schemas you want Claude to query. Claude Tag connects with its own credential instead of borrowing a person's, so this dedicated user is the identity behind the queries Claude runs, and its role determines which data Claude can reach.

After the user and role exist, generate a programmatic access token for that user in Snowsight, Snowflake's web interface. That token is what you paste into the connect form when you add the Snowflake connector in Claude Tag.